Olek, an IT administrator at an architecture practice, mistyped a colleague's email address while asking her to join the practice's organization on Anthropic's Claude API. Nobody has acted on the request yet, and he wants to withdraw it.

Delete Invite, one of the Claude API's organization endpoints, is made for this case: it deletes a pending invite. Olek sends a DELETE request with the ID of the mistaken invite in place of `{invite_id}`:

```
DELETE /v1/organizations/invites/{invite_id}
```

The condition to note is the word pending. The operation is defined as deleting an invite in that state, which describes Olek's unanswered one. The path is the same one that Get Invite uses, so only the HTTP method separates the two: GET retrieves the invite by ID, while DELETE removes it.